One request too early: that was the bug in a grant application agent. Its code predicted when the history would be summarized and applied new settings on that same call, making the summary step oddly expensive.

On the Claude API, compaction runs a summarization pass once the prompt crosses a token trigger, and that pass can read the context from the prompt cache if nothing broke the cache. Anthropic's August 25, 2026 triage-agent test on Claude Sonnet 5 (5-minute cache, six sessions) made an effort switch and added a tool on the triggering request. The pass wrote the 81,000-token context to the cache instead of reading it, costing $0.21 USD against $0.04 USD. The session cost $0.92 USD, versus $0.75 USD with the changes on the first request after compaction.

The agent should leave the triggering request unchanged and apply both changes on the following one.